To test an alerting hook, a developer at a climbing gym management app needs a realistic fixture for a message from Anthropic. Such a message is a Safety Notice, and the Safety Cases API (in beta, part of the Compliance API) returns it with eight fields. The `message` text here is a placeholder:

```json
{
  "type": "compliance_review_notice",
  "id": "rvn_01Jt5Yw2MnQx8VbK4zRcHd6F",
  "organization_id": "abcdef01-2345-6789-abcd-ef0123456789",
  "case_ids": ["rvc_01Hq3Zt8KpWv5NcR2yLbXs7D"],
  "kind": { "type": "response_requested" },
  "created_at": "2026-11-27T18:00:00Z",
  "message": "...",
  "respond_by": "2026-11-30T18:42:07Z"
}
```

`case_ids` names the Safety Cases that the notice is about, `kind` is an object rather than a string, and `respond_by` is `null` when there's no deadline. If the hook will also read Safety Notice files, it needs a second fixture. The file has the same fields, except that it leaves out `type` and `organization_id` and adds `schema_version`.